A cooking app has a main agent limited to a few recipe sites. The developer adds a wine-pairing helper agent, gives it a list that includes a wine site, and is puzzled that the helper still cannot open that site.

This follows from how Claude Managed Agents (beta, header `managed-agents-2026-04-01`) combines domain lists in a multiagent session. For `allowed_domains`, the only hosts a tool may reach, `web_search` or `web_fetch` gets to a host only when every applicable list covers it. For `blocked_domains`, the hosts a tool may never reach, the lists add together, so a block from any of them holds.

An agent listed in `predefined_agents` under `subagents` can thus narrow a web tool's reach but can never widen it. The wine site is missing from the main agent's `allowed_domains`, so the helper's entry has no effect. The site has to appear on the session agent's list too.